`span.model_request_start` and `span.model_request_end` bracket the live-preview events of a normal Claude Managed Agents turn, whose order is fixed:

1. `session.status_running`
2. `span.model_request_start`
3. `event_start`
4. any number of `event_delta` events
5. the buffered `agent.message`
6. `span.model_request_end`

A turn that errors or is interrupted may skip step 5, yet `span.model_request_end` is still delivered. A client should respond to it by closing any preview that has not been reconciled, meaning not yet replaced by its buffered message.